**Q: I'm auditing our machines for anything that configures Claude Code directly, apart from the Claude Desktop on 3P profile. Is `managed-settings.json` the only place to look?**

It's one of four. Claude Code in a Code session of Claude Desktop on third-party (3P) can be configured directly through any of these:

- A `managed-settings.json` file
- An OS configuration profile for Claude Code
- A Windows registry policy under `HKLM\SOFTWARE\Policies\ClaudeCode`
- Server-managed settings, when the Claude API is the inference provider

If a Code session has any of the four, Claude Code treats it as the administrator policy and by default ignores the managed policy values from Claude Desktop. The exception is a session that gets `code` settings from a Claude apps gateway.